Under the estate-and-tax-brief skill in Anthropic's Claude for Financial Advisors plugin, every CRM write pauses for advisor approval. Claude is instructed to create only the follow-up tasks the advisor approves, whether that is all of the drafts, some of them, or edited versions. The tasks go into the CRM that Step 1 read from for the recap of the last meeting. If more than one CRM was connected, that is the one the advisor named as book of record. Claude then confirms with a short summary of what was written.